`user.message` content in Claude Managed Agents is persisted with the session, and the system prompt is treated the same way. An API key written into either one is durably stored and stays readable through the API for the life of the session. Neither is a safe channel for handing credentials to an agent. Cloud environments offer a vault `environment_variable` credential for that job. Where that credential doesn't fit, as in self-hosted sandboxes (which don't support it yet), a custom tool executed by your own process keeps the key on your side.